**File and Word details in Claude for M365 metrics**

Claude for M365 metrics, sent by the add-in to Anthropic, include two facts about the open file: whether it is the sample file that opens when the add-in is installed, and whether it is read-only. Word adds more. There the metrics give the file's Track Changes setting and the kind of list edit Claude attempted, which is a new bulleted list, a new numbered list, or an item added to a list.